When an iPhone Duo simulator isn't available in Claude Code Desktop's iOS Simulator pane, a public beta feature on macOS, three Xcode conditions are worth checking. The Xcode version must be 27.1 or later. Its iOS simulator runtime, which includes the iPhone Duo simulator, must be installed; that is iOS 27.1 for Xcode 27.1, and Xcode's Components settings offer the download. Finally, if several Xcode versions are on the Mac, the selected one must be 27.1 or later. Select it by passing its path to `sudo xcode-select -s`, then quit and reopen Claude Desktop, which must itself be v4.29.0 or later.